**Availability of the Plugins API**

The Plugins API, the part of the Claude API that includes endpoints such as List Plugin Installation Settings (`GET /v1/organizations/plugins/{plugin_id}/installation_settings`), is available to Claude Enterprise organizations only. Two groups are explicitly excluded. Claude Platform organizations, also called Claude Console organizations, do not have it, and neither do organizations with HIPAA readiness enabled.